**I got an `overloaded_error` when listing user profiles by enforcement status on the Claude API. Did I send a bad filter?**

That error points to something else. A `GET /v1/user_profiles` request that uses the `enforcement_status[]` filter fails with `overloaded_error` when a profile's enforcement actions cannot be read for the moment. It reflects a momentary inability to read that data.

Keep it distinct from the other error tied to this filter: `invalid_request_error` is what you get when you send `enforcement_status[]` under the `user-profiles-2026-09-04` beta header or an earlier one. Code that filters by `unrestricted`, `pending`, `restricted` or `banned` should be prepared to handle both error types.